**Verify MCP webhooks on raw bytes, before parsing**

A receiver checking an MCP webhook needs the HTTP body bytes as they arrived, before any parsing or re-serialization. SEP-3415, the MCP Events extension created 2026-10-05, prohibits computing the HMAC over JSON that has been parsed and serialized again. To get the key, the receiver strips `whsec_` from the secret and base64-decodes the rest. It then joins two header values, as UTF-8 with dots, in front of the body:

```
HMAC-SHA256(secret, webhook-id + "." + webhook-timestamp + "." + body)
```

The base64 result, with `v1,` in front, is what the server sends in `webhook-signature`.